Where the best trial sites are, and what they can do, are questions a planner can bring to Claude. Examples include the geographical distribution of top-performing sites across countries or regions, their physical addresses, and which sites sit in particular countries. A user might also ask Claude to research which sites have advanced neuroimaging like tau PET and can perform lumbar punctures. These are use cases of Site Ranking in the Medidata connector, limited to Intelligent Trials/Study Feasibility subscribers whose access matches the query.